**Conflict resolution rules for `read_write` memory stores**

Conflict resolution is done by the worker, the process that syncs memory stores with a Claude Managed Agents self-hosted sandbox (beta). It applies to stores attached with `access: "read_write"` and happens at the next sync after both copies of a memory changed.

| Store | Sandbox | Winner |
| --- | --- | --- |
| Changed | Changed | Store: its version overwrites the file |
| Changed | Deleted | Store: its version is written back |
| Deleted | Changed | Sandbox: the memory is created again from the file |